Each member of a book club app links their own chat workspace, so an agent can post reading reminders on their behalf. The developer has started a spreadsheet that maps member IDs to tokens and suspects there is a better home for them.

Claude Managed Agents offers vaults, which store credentials for MCP servers (the tool servers an agent connects to). In the Ruby SDK, vaults live under the beta namespace:

```ruby
require "anthropic"
client = Anthropic::Client.new

vault = client.beta.vaults.create(
  display_name: "Alice",
  metadata: {external_user_id: "usr_abc123"}
)
puts vault.id # "vlt_01ABC..."
```

`display_name` gives the vault a readable label. The `metadata` hash can carry the member's ID from the app's own user table, which ties the vault to that person. The returned ID begins with `vlt_`, and later calls that add credentials or start sessions take that value.